Claude for small business lets an owner set a task up once and then have it run on the owner's schedule. Anthropic's examples include follow-ups, overdue invoices and reorders. One workflow sends a Monday brief to Slack at 6:30 every Monday without being asked. The brief highlights cash, weekend sales, the week ahead, and the one thing that needs the owner's attention that day.